# Pull request description: update the feature-building agent's prompt for Claude Opus 4.8

The agent implements features in a web app and narrates its work in a chat panel. This change adjusts its system prompt for Claude Opus 4.8.

**Removed: forced status messages.** The line "After every 3 tool calls, summarize progress" was scaffolding, meaning an instruction added to force interim updates. Claude Opus 4.8 gives more regular, higher-quality updates through long agentic traces, so we are trying the agent without it. If length or content then suits the panel badly, the follow-up is to describe the wanted updates explicitly and include examples.

**Added: subagent guidance.** A subagent is a helper agent that the model spawns for part of a task. Claude Opus 4.8 tends to spawn fewer by default and responds to explicit direction:

```text
Do not spawn a subagent for work you can complete directly in a single response (e.g. refactoring a function you can already see).

Spawn multiple subagents in the same turn when fanning out across items or reading multiple files.
```

**Shortened: design text.** For earlier models, Anthropic recommended the lengthier snippet in the frontend-design skill against the generic "AI slop" look. Claude Opus 4.8 produces distinctive, creative front ends with less, so this block replaces it:

```text
<frontend_aesthetics>
NEVER use generic AI-generated aesthetics like overused font families (Inter, Roboto, Arial, system fonts), cliched color schemes (particularly purple gradients on white or dark backgrounds), predictable layouts and component patterns, and cookie-cutter design that lacks context-specific character. Use unique fonts, cohesive colors and themes, and animations for effects and micro-interactions.
</frontend_aesthetics>
```

**Needs review: style paragraph.** Long-form prose can shift with any new model, and our release write-ups depend on a set voice. Please re-evaluate the style paragraph against the Claude Opus 4.8 baseline: direct, opinionated, sparing with emoji, and light on validation-forward phrasing.